**Change request: adding refresh tokens to a Linked billing app**

**Context.** Our app uses Linked billing, part of the Claude Platform OAuth beta, to bill Claude API requests to customers' Claude organizations. Each approval creates a connection between a customer's organization and one of our user profiles. Today the pushed authorization request, which our back end sends to `https://auth.claude.com/v1/oauth/par` to start an approval, asks for the scope `billing:attribution`. That scope returns no refresh token.

**Question to settle first.** The need for a refresh token depends on how the back end bills. The change should go ahead only if our billing path requires one.

**Proposed change.**

1. Turn on **Offline access** for the app, which the wider scope requires.
2. Edit one field in the request body:

```python
# before
"scope": "billing:attribution",
# after
"scope": "billing:attribution offline_access",
```

**What stays the same.** The request still carries the client ID and client assertion, the customer's user profile ID, the registered redirect URI, the `state`, and the code challenge made from the PKCE verifier. These two fields also remain, because they mark the request as a Linked billing request:

```python
"connection_type": "organization_shared",
"connection_auth_target": "platform",
```

**Effect on customers who are already linked.** Adding `offline_access` for a linked customer does not amend their current connection. It makes a new connection, and the new one replaces the earlier one. The callback handler must store the connection ID and OAuth tokens from the new code exchange, and nothing should keep relying on the connection that was replaced.

**Effect on new customers.** They have no earlier connection, so their first approval simply uses the wider scope.